**Q: I've traded on DV360 for years, and most of my week goes to upkeep and not new builds. My understanding is that Markifact's plugin for Claude also covers ongoing work like pacing and targeting. Is that correct?**

That is correct, going by the plugin's listing in the Claude marketplace. The listing for Display & Video 360 by Markifact names five things that Markifact's Display & Video 360 MCP manages in Display & Video 360 (DV360): budgets, pacing, targeting, channels and keyword lists. It also says that the MCP pulls reports. These management and reporting functions sit beside the build functions, which cover campaigns, insertion orders and line items. Any change to a budget, pacing setting or keyword list waits for the user's approval, according to the same listing.